Cleaning up the originals is the last part of converting a `.claude/` setup into a Claude Code plugin, and it waits until the plugin loads without `--plugin-dir`, the flag that loads a plugin for one session. Then delete the skill, agent, and command files in `.claude/` that you copied, plus the `hooks` object in your settings file. Keep agent files in `.claude/agents/` that set `permissionMode`, `hooks`, `mcpServers`, or `initialPrompt`, since plugin agents ignore those fields. Don't clean up at all if you also work where a repository plugin doesn't load, such as a `claude -p` run in a never-trusted CI checkout.